Five people at a retail company message the same HR coordinator, Bea, in one day. A vice president wants a recap of yesterday, a new hire asks who knows the authentication system, someone needs the vacation rules, a project lead wants current blockers, and a manager is preparing a review.

Each request matches a use for which Claude enterprise search, the "Ask Your Org" project on Team and Enterprise plans, is particularly valuable. Executive briefings start with "What happened yesterday while I was out?" Policy and process questions look like "What is our vacation policy?" Onboarding covers "How does our authentication system work?" Project research includes "What are the current blockers on the Infrastructure project?" For performance reviews, the manager can ask, "Summarize team contributions to the Platform initiative".